`anthropic_external_key` and `anthropic_workspace` are examples of Anthropic Terraform provider resources that act on a whole organization. On Claude Models on Google Cloud (Anthropic managed), configured with `platform = "google_cloud"`, resources of that kind require the IAM role `roles/claude.admin`. The role must be held by the account behind the Application Default Credentials that the provider authenticates with.

```hcl
# Needs roles/claude.admin on platform = "google_cloud"
resource "anthropic_workspace" "research" {
  name = "research"
}
```